**`shared.exit_ticket` in the ELA mapping**

`shared.exit_ticket` is the `lesson.json` entry for the closing item of an ELA lesson in Anthropic's `k12-lesson-plan-creation` skill. Its shape is:

```
{student: <prompt>, teacher?: <collection note>}
```

The `student` field holds the prompt, and the optional `teacher` field holds a collection note. The criteria for sorting responses sit elsewhere: they form a `cards` block that Claude places in the lesson plan after pulling in the exit ticket. The skill points to `example_lesson.json` as the illustration.